Claude in Amazon Bedrock is reached from the Claude SDKs through the `AnthropicBedrockMantle` client, which is documented per language. Model IDs on this platform carry the prefix `anthropic.`. Feature availability, regions and authentication paths are documented specifically for Amazon Bedrock, so a developer should confirm there that a needed feature and region are offered before depending on them.